**I assumed that posting `{}` to the Claude API's stop endpoint for self-hosted work kills the work item on the spot. Is that right?**

No. An empty JSON body gives you a graceful shutdown. The beta Stop Work endpoint, `POST /v1/environments/{environment_id}/work/{work_id}/stop`, decides between a graceful and a forced stop with the optional boolean `force`, and its default is `false`. When you call it with `-d '{}'` in curl, `force` is absent, the default applies, and the work item (the unit of work running in your self-hosted environment) is shut down gracefully. An immediate stop without graceful shutdown happens only when you ask for it explicitly, by sending `-d '{"force": true}'`.